Turning off `liveArtifactsEnabled` in Claude Desktop on 3P (third-party mode) deletes no live artifacts, the interactive pages Claude saves on users' computers. They no longer open, however, so they cannot use connectors or ask Claude. Users can view a saved preview where one exists, but viewing it does not count as use. As a result, `chatSessionRetentionDays` can still delete the live artifacts that were made in chats.